**Claude asked for `read_file` and `list_dir`, and meanwhile my background build finished. Does the build result wait for a quieter moment?**

It doesn't need to wait. With async tools on the Messages API, when Claude's last response contained tool calls, a late result (the later `tool_result` for a call first answered with `status: "running"`) goes in the same `user` message that answers those calls. Here `toolu_01` is the build:

```json
{
  "role": "user",
  "content": [
    { "type": "tool_result", "tool_use_id": "toolu_04", "content": "port = 8080" },
    { "type": "tool_result", "tool_use_id": "toolu_01", "content": "Job 3: build succeeded." },
    { "type": "tool_result", "tool_use_id": "toolu_05", "content": "src/ tests/ config.toml" }
  ]
}
```

The `tool_result` blocks can appear in any order among themselves. If the message also has text, it comes after all of them, as in every `user` message.